**Tracing refusal categories and identifying Bedrock callers in C#**

The category of a refusal started appearing on the client's OpenTelemetry spans on 2026-12-14, a change made in Anthropic C# SDK 13.21.0. A separate addition concerned Amazon Bedrock, where a caller that is a root user or an IAM user got its own caller type. Those two types came with version 13.22.0 of the same SDK, dated 2026-12-16.